Fourteen Claude models on the Amazon Bedrock `bedrock-runtime` endpoint can stream progress lines during reasoning through the Messages API with no warning attached about the beta header. Claude Haiku 5.5 is one. Three are Sonnet versions (5, 5.5, 5.6), five are Opus versions (4.7, 4.8, 5, 5.5, 5.6), two are Mythos versions (5.1, 5.2) and three are Fable versions (5, 5.1, 5.2). The capability they share is thinking titles, a beta that requires the `thinking-display-titles-2026-12-01` header, which Claude 4.6 and earlier models on the endpoint might refuse with a 400 error.